**Old CA Secret: removed last when you replace your own CA on Helm**

The old CA Secret is the Kubernetes Secret that `certificates.caSecret` named before you replaced the certificate authority (CA) and key you supplied to a Claude Enterprise MCP tunnel. You record its name before changing that Helm value. After an Owner revokes the old CA, delete that Secret in each cluster; this is the one step that follows revocation. Two Secrets must stay: `mcp-tunnel`, and whichever one `certificates.caSecret` names now.